**Q: How do I list the reports TRES Finance can generate?**

Run this query against the TRES Finance GraphQL API:

```graphql
query { availableReportTypes { name exportType entitiesType llmDescription } }
```

It returns the available report types. The `tres-report-create` skill in the TRES Finance plugin for Claude Code carries its own catalog table, but it treats `availableReportTypes` as authoritative, because the organization's catalog evolves. When someone requests a report that is missing from the table, the skill tells Claude to derive it from the schema rather than guess. The same query is the skill's suggested way to discover what exists when a user's wording doesn't clearly match a report.